`AmbientCapabilities=CAP_NET_BIND_SERVICE` is the systemd line to add when Claude Code's self-hosted Agent Proxy has to listen on a port below 1024. Add it by running `sudo systemctl edit agent-proxy`:

```
[Service]
AmbientCapabilities=CAP_NET_BIND_SERVICE
```

The proxy doesn't need root, even for such a port. Its default addresses, `:8080` for the listener and `:8081` for the health listener, use ports above 1024.